**I assumed the General Translation connector for Claude only handles short snippets pasted into chat. Is that all it can translate?**

No. On-the-spot text translation is one of two modes. With the General Translation connector, Claude can also upload source files and queue translations into the locales that your project targets. After a translation is queued, Claude can check how far it has progressed, and it can download the translated files or review them. So the connector covers a quick sentence as well as the file-based workflow of uploading, queuing, tracking and reviewing. General Translation itself is an AI localization platform for software teams.